**`completed` means my plugin version is cleared, right?**

*New to the Claude Plugins API. The content scan finished, so I expected to serve the version, but it's blocked.*

`completed` only says the scan ended. A result of `fail` or `unknown` still blocks the version, while `pass` and `warn` do not.

With `fail`, read `reason` in the `content_scan` object for the main concern. Then change the files and store a new version, or accept the concern by allowing the failed scan in claude.ai.

With `unknown`, store a new version. If that one reads `unknown` as well and you have nothing to change in the files, contact support.